Claude is in use at financial services organizations for a range of tasks, according to Anthropic's guide "Claude for the financial industry." The guide's foreword names six of them: research, deal work, analysis, claims, model reviews, and reporting. It ends the list with "and more," so the six named uses are not presented as the complete set.